The 2026 State of AI Agents Report on claude.com asked which option best described an organization's plans for building AI agents over the next year. Multi-step processes within single departments drew 39%. Cross-functional projects drew 29% overall and 38% among enterprises. Repetitive single-step tasks, such as data entry or basic customer queries, drew 16%, and autonomous agents for strategic initiatives requiring minimal human oversight drew 13%. Another 3% did not plan to build or implement AI agents.